Either of two conditions generally requires an adverse event to be submitted on a serious adverse event (SAE) form: the principal investigator or Sub-investigator judges it serious, or it fits the SAE definition given in Section 8.3.2 of the protocol template. According to Section 8.3.6 of the FDA clinical protocol template in Anthropic's clinical-trial-protocol skill, the completed form goes to the study's Data Coordinating Center (DCC), provided that the study has one.